# Managing Claude Academy completion badges: what you do yourself and what needs support

Your learning is the page at academy.claude.com that lists every completion badge you have earned on Claude Academy. A completion badge is Academy's record of a completed course. Most badge tasks start from that page.

**Do it yourself**

- *Get a file copy.* Open the badge and choose Download PDF. No request to support is needed.
- *Show it on your profile.* Open the badge and choose Add to LinkedIn.
- *Change the printed name.* Open the badge and choose "Edit name", whenever you like. The badge's public verification link, which others use to confirm it is genuine, doesn't change, so links you have posted continue to work.
- *Retrieve a certificate from anthropic.skilljar.com.* Import your history from that older course site. Each certificate then appears on Your learning as a completion badge bearing its original date, ready to download or share. For the certificate PDFs from the old site itself, download them before it closes in early December, since they can't be downloaded there afterward.

**Ask support**

- *Delete a badge.* Self-service deletion doesn't exist yet. Write to support through the support messenger in the corner of the page. Consider the effects first: the deletion can't be undone, and the link you shared for that badge will stop working. Your course progress remains, so you can claim another badge later, and it will have a different link.